**Q: I looked for a way to script Claude model enablement on Vertex AI for our Office add-in rollout, and it seems someone has to click through it by hand. Is that so?**

That matches the `claude-for-msft-365-install` setup guide, which says accepting the EULA has no API. The admin opens the Model Garden page for the project:

`https://console.cloud.google.com/vertex-ai/publishers/anthropic?project=<PROJECT_ID>`

There they confirm that at least one model shows **Enabled**, not "Request access", for their region. For Outlook, that model should be Opus 4.7+ or Sonnet 5+. If the page says "Request access", the admin clicks through, accepts the terms and waits for the model to be enabled. The setup wizard makes no API call until the admin confirms.